**I administer Claude Code for a whole engineering org. How do I set a guardrail that individual developers can't switch off locally?**

Use managed settings. In Claude Code these are deployed by an administrator, and a user's local config cannot override them. Anthropic says they are the only way to enforce a guardrail that is both deterministic and organization-wide. Hooks and permissions are the deterministic enforcement methods in general, and managed settings go further by putting the configuration beyond a developer's local control. Hooks can be registered in managed policy settings as well as in `settings.json`.